**Why a project doc can arrive without inline text**

If an agent reads a project doc in the TypeScript Agent SDK and the result has no `content`, the doc may have been too large to return inline. Larger docs are written out, and the result points to them with a path in `local_file`. Only small text docs are placed directly in the `content` string. Code that consumes the result should therefore look at both fields instead of assuming the text is always embedded. This behavior belongs to the `Projects` tool's `project_read` method.